`brand-voice-enforcement` is the skill that orchestrates enforcement in the Brand Voice plugin, which Tribe AI built for Claude Cowork. Two reference files support it. `before-after-examples.md` gives content type transformation examples. `voice-constant-tone-flexes.md` holds a tone matrix and the "We Are / We Are Not" framework, which the plugin's README says gives Claude a clear operating boundary.

```
├── brand-voice-enforcement/
│   ├── SKILL.md
│   └── references/
│       ├── before-after-examples.md
│       └── voice-constant-tone-flexes.md
```